To find out which blockchains or exchanges a TRES Finance organization has fully switched off for collection, the quickest route is a single field, `disabledPlatforms`:

```graphql
query { admin { disabledPlatforms } }
```

The same place answers two other questions: what the organization's display name is (`orgName`) and which SSO login methods are available (`auth0Connections`). All three sit beside `organizationSettings` on the `admin` query, as documented in the tres-settings-management skill of the TRES Finance plugin for Claude Code.